Two engineers at a game studio are merging their provisioning tools. One tool loops over workspaces and adds bots to each. The other loops over bots and assigns each its workspaces. They worry that the two approaches produce different kinds of records that need reconciling.

In the Claude API's beta organization methods, the two directions lead to the same result. `POST /v1/organizations/service_accounts/{service_account_id}/workspaces`, named Add Workspace To Service Account, is the mirror of `POST /workspaces/{workspace_id}/service_accounts`. The first is addressed from the service-account side, with the workspace given as `workspace_id` in the body, while the second has the workspace ID in its path. Both create the same membership, so each tool can keep the direction that suits its loop. The service-account-side call requires an `org:admin` OAuth access token rather than an Admin API key.